**Auto-merge and auto-complete during a Claude Code watch**

Auto-merge, or auto-complete, has the code host merge a pull request once the checks and reviews allow it. If the setting is on, what Claude does during a watch can bring that merge about. Resolving a thread is one example. A watch is Claude's ongoing work on the pull request, started by `/ship` after its review or by `/steward`. To prevent such a merge, turn off auto-merge or auto-complete for the pull request.